**Q: New to Claude artifacts. How do I ask for a change without going back to the chat?**

Open the artifact, select the Claude icon in its corner, and type what you would like changed. That is the whole procedure in the beta that Anthropic announced on November 30, 2026, for asking Claude from inside an artifact.

Two conditions apply to the artifact itself: it must be eligible, and it must be one that you can edit. Your account also has to be part of the beta, which at announcement was rolling out to some Pro, Max, and Ultra accounts.